**Reading more than 20 Claude Academy enrollments**

A plain request for an organization's Claude Academy enrollments uses a page size of 20. To get larger pages, set `limit` to as much as `1000` (the minimum is `1`). To continue past a page, copy the `next_page` token from the response, which is a string or null, into the next request's `page` parameter, which accepts 1 to 1024 characters. This is the pagination of the Claude API's beta List Academy Enrollments endpoint, available to Claude Enterprise organizations but not to Claude Platform (Claude Console) organizations or those with HIPAA readiness enabled.

```bash
# NEXT_PAGE holds the previous response's next_page token
curl -G https://api.anthropic.com/v1/organizations/academy/enrollments \
    --data-urlencode "limit=1000" \
    --data-urlencode "page=$NEXT_PAGE" \
    -H 'anthropic-version: 2026-10-21' \
    -H "Authorization: Bearer $ANTHROPIC_API_KEY"
```